The `action` field takes one of three values in Claude Tag rule events, the Activity Feed records named `ccr_agent_proxy_rule_created` and `ccr_agent_proxy_rule_updated`:

* `allow` marks an allow entry.
* `deny` marks a block entry.
* `require_approval` marks an entry that requires approval.

The value reflects the Bundle's domain entry as it is after the change. Claude Enterprise organizations are the only ones with access to the Claude Tag API, which is in beta.